`"anthropic[bedrock]<2"` is the pip requirement for using the Anthropic Python SDK with Amazon Bedrock's `bedrock-runtime` endpoint.

```bash
pip install -U "anthropic[bedrock]<2"
```

The `<2` bound holds the package on the last major version before API version `2026-10-21`. Newer SDK versions send `2026-10-21` by default, and Claude models numbered 4.6 or lower do not support it on Bedrock, where such requests can fail with a 400 error.